A lawyer who cannot open a given matter or folder in the firm's document management system will not reach it through Anthropic's desktop application either. The reason, as the Claude for legal adoption roadmap explains, is that the Model Context Protocol (MCP) connectors sign in as the end user and keep to matter-level and folder-level entitlements. These connectors link iManage, NetDocuments, Box, and further document management systems to Claude Cowork.